**Q: Business+ limits for the main Zoom REST API?**

The rate-limits reference in the Zoom Plugin, a partner-built Claude plugin in Anthropic's knowledge-work-plugins repository, gives one rate for each endpoint category on a Business+ account:

| Category | Business+ rate |
|---|---|
| Light | 80/sec |
| Medium | 60/sec |
| Heavy | 40/sec |
| Resource-Intensive | 20/min |

A daily limit applies on top of those rates for the last two categories. Heavy and Resource-Intensive requests share a combined allowance of 60,000 per day, so the figure covers both categories together and is not granted to each separately. Note the unit in the last row: Resource-Intensive is counted per minute, while Light, Medium and Heavy are counted per second.